Waiting a second or two and then resending is the right reaction when deleting a Plugin's installation setting through the Plugins API (Claude Enterprise organizations only) comes back as `503` with `x-should-retry: true`. The second attempt may produce a `404`, and on such a repeat that status indicates the setting has already been removed. This retry behavior applies to `DELETE /v1/organizations/plugins/{plugin_id}/installation_settings/{target}`, known as Remove Plugin Installation Setting.